# Build log: first Safety Cases call from Claude Platform on AWS

*An illustrative engineer's log.*

**09:10.** Goal for today: list our Safety Cases (cases that Anthropic sends us to review) through the Safety Cases API. It is part of the Compliance API and is in beta here, as it is on the Claude API and on Claude Models on Google Cloud (Anthropic managed).

**09:25.** The Compliance API was off. It has to be on first, on any of the three platforms, so I had it turned on.

**10:00.** Permissions for the calling IAM principal come in two parts: the IAM actions for Safety Cases, plus the two AWS STS actions that every caller needs. The Safety Case actions cover every workspace, so I requested them for the job's principal alone and not for the whole team.

**10:40.** I had sketched a loop over regions. Removed it. Whichever region's base URL I call, the result includes the Safety Cases of every region.

**10:55.** Dropped the `anthropic-workspace-id` header from the draft as well, because this API doesn't need it.

**11:20.** The sample code that I started from sends Claude API credentials to `https://api.anthropic.com`. Neither applies on this platform. I replaced the address with one of our regional base URLs and switched authentication to AWS credentials. The `anthropic-version` header stays on every request.

**11:45.** Listed Safety Cases and got 200 with zero entries. An empty list is still success: the 200 shows that this principal can list cases.